**Anthropic's marketplaces that need no pin**

Four Anthropic plugin marketplaces can install automatically without a pin in Claude Desktop on 3P: `anthropics/knowledge-work-plugins`, `anthropics/financial-services`, `anthropics/claude-for-legal`, and `anthropics/life-sciences`. The entry must use the `github` source and leave out `ref`, and every device then tracks the newest version that Anthropic publishes. Naming a branch or tag in `ref` ends the exemption, and a full commit SHA is needed instead. `anthropics/claude-plugins-official` is never exempt and always requires a full commit SHA.

```json
{
  "source": "github",
  "repo": "anthropics/knowledge-work-plugins",
  "installationPreference": "auto_install"
}
```